**The connection check is green, yet every session fails**

After an update, analysts at an insurance office report that Claude Desktop on 3P (third-party inference) won't answer. Their administrator, Lena, clicks **Test connection** and it passes. Sessions still end with:

```
Unable to connect to API (INVALID_PURPOSE)
```

The cause is a stricter certificate check. In Claude Desktop 19.28495.1 or later, the agent (the Claude Code engine that the app runs for sessions in the Claude and Code tabs) can refuse a private root or intermediate certificate in two cases: the certificate isn't marked as a certificate authority, or its extended key usage leaves out server authentication.

A passing **Test connection** doesn't rule this out, because sessions can fail even when that test succeeds. Lena should inspect each private root and intermediate certificate in the chain for those two properties instead of relying on the test.